Choosing the content mode of OpenTelemetry traces in the Anthropic Go SDK happens when the client is created. Both the mode value and the function that applies it come from the SDK's `option` package. To select the mode `option.OpenTelemetryContentModeContent`, for example, wrap it in `option.WithOpenTelemetryTracesContentMode` and give the result to `anthropic.NewClient`.

```go
client := anthropic.NewClient(
    option.WithOpenTelemetryTracesContentMode(option.OpenTelemetryContentModeContent),
)
```